A sales operations lead, Priya, keeps hearing that the AI note-taker vanishes from client calls, and she has been polling colleagues in chat to guess why. The answer is recorded in the Claude API's compliance activity feed, which lists activities for the authenticated tenant. She can filter it to changes in the Claude Meetings assistant's state:

```
GET /v1/compliance/activities?activity_types[]=meeting_assistant_updated
```

On each `meeting_assistant_updated` activity, `leave_cause` says why the assistant left the meeting. The field is set only when `action` is `ended`, so she should skip records with other actions such as `joined` or `paused`. It takes one of nine values: `asked_to_leave`, `meeting_ended`, `meeting_idle`, `notice_not_posted`, `participants_not_verified`, `removed_by_host`, `service_ended`, `stop_requested` or `unspecified`. Counting records by that value separates `meeting_ended` departures from `removed_by_host` ones. A page can hold fewer than `limit` activities, so she keeps paging until `has_more` is `false`.